A mobile developer works in an app repository but regularly brings a shared library's folder into the same session. That folder has its own instruction file for Claude, and he wants it loaded too.

Claude Code 2.1.20 added support for loading `CLAUDE.md` files from additional directories. Two things are needed. The directory has to be specified via the `--add-dir` flag, which adds extra directories to a session. The feature also requires this setting:

```
CLAUDE_CODE_ADDITIONAL_DIRECTORIES_CLAUDE_MD=1
```

Since the setting is a requirement, passing `--add-dir` alone was not enough in 2.1.20 to load the extra file. With the value set to `1` and the library's folder passed through `--add-dir`, Claude Code loads the `CLAUDE.md` file from that folder.